A QA engineer, Lukas, is reviewing a colleague's agent that branches conversations. He wants evidence that the side experiment left the main conversation alone, and he needs to know how to get back to it.

In the Claude Agent SDK, a fork is a new session copied from an existing one. To return to the original thread afterwards, Lukas calls `query()` with only `resume` set to the original ID, leaving out the fork flag. In Python the options are:

```python
options=ClaudeAgentOptions(resume=session_id)
```

In TypeScript they are:

```typescript
options: { resume: sessionId }
```

Two observations give him his proof. The fork's session ID should differ from the original ID, and the resumed original should carry on with its earlier topic, for instance a JWT refactor when the fork explored OAuth2. Together these confirm that forking did not modify the original history.